**Server-side Auto mode checks** (`inferenceGatewayAutoModeServerChecks`) controls whether Claude Desktop sessions on an LLM gateway ask the model provider to review Auto mode actions. While it is on, they ask, and it is on whenever the key is left unset. There is one exception to the off state: once Claude Code's built-in safety check ends for all organizations on February 16, 2027, Claude Desktop 19.9903.1 or later requests the provider's review even when the setting is off.